# Replacing a workspace API key for a Managed Agents service

A service creates Managed Agents sessions, uploads through the Files API, and uses Skills, all with a workspace API key. The team is moving it to Workload Identity Federation, in which a JWT from the identity provider is exchanged for a short-lived Anthropic token under a federation rule.

**Scope.** The rule's `oauth_scope` should be `workspace:developer`. It grants what a workspace API key has in the same workspace: all non-administrative Claude API endpoints, namely Messages (with streaming and token counting), Models, Managed Agents and their sessions, Files, and Skills.

**Resulting permissions.** The token's power is the intersection of that scope and the `organization_role` of the service account the rule targets. Because the scope is a ceiling, a broader role on the account does not raise the token above it.

**Profile.** The parameters go in `configs/production.json` under the configuration directory:

```json
{
  "version": "1.0",
  "authentication": {
    "type": "oidc_federation",
    "federation_rule_id": "fdrl_...",
    "service_account_id": "svac_...",
    "identity_token": {
      "source": "file",
      "path": "/var/run/secrets/anthropic.com/token"
    }
  },
  "organization_id": "00000000-0000-0000-0000-000000000000",
  "workspace_id": "wrkspc_...",
  "base_url": "https://api.anthropic.com"
}
```

The rule ID, service account ID, and token location sit inside `authentication`. The organization, workspace, base URL, and `version` stay outside it.

**Cutover.** Ship the file in the container image, set `ANTHROPIC_PROFILE=production`, and unset `ANTHROPIC_API_KEY`, which otherwise overrides federation entirely. Unset it rather than blanking it, since an empty string can still occupy its precedence slot. The profile serves the Claude SDK and the `ant` CLI, and it also authenticates Claude Code and the Claude Agent SDK, which resolve the active profile in the same order.